Suppose a user completes a sign-in with Claude (a beta feature) and the app's authentication library throws out the resulting ID token. Troubleshooting begins with one comparison. On one side is the signing algorithm the library, or the identity service, expects. On the other is the algorithm Anthropic actually used, ES256 or RS256, which the token's header records in its `alg` value.